"We use Claude through AWS" can mean two different platforms, and the Anthropic TypeScript SDK has a package for each. If the platform is Claude Platform on AWS, the client is `AnthropicAws`, which is available in beta and comes from `npm install @anthropic-ai/aws-sdk`. If the platform is Amazon Bedrock, the client is either `AnthropicBedrockMantle` or `AnthropicBedrock`, and both come from `npm install @anthropic-ai/bedrock-sdk`.